**`/model`, `/compact`, and `/clear` when enabling an advisor**

The `/model` command is how a Claude Code user switches to a compatible main model when the current one doesn't support the desired advisor. The advisor is a second, typically stronger model that Claude consults through a deprecated tool. If the switch happens mid-conversation, run `/compact` or `/clear` to make sure the advisor applies.

```
/model
/compact
```